**Q: I was going to request `user:read:zak:master` for Zoom's ZAK call, since the token endpoints have a master scope. That exists too, right?**

It isn't listed. The granular OAuth scopes reference in the partner-built Zoom plugin (anthropics/knowledge-work-plugins) gives only two scopes for the "Get the user's ZAK" endpoint: `user:read:zak` and `user:read:zak:admin`. You are correct about the token endpoints, which do come in three variants. "Get a user's token" lists `user:read:token`, `user:read:token:admin` and `user:read:token:master`. "Revoke a user's SSO token" lists `user:delete:token`, `user:delete:token:admin` and `user:delete:token:master`. The ZAK endpoint has its own `zak` scope and does not share that three-variant pattern.